Sending a supplier the wrong revision of a drawing is a classic, expensive sourcing mistake. To prevent it, Claude halts the alternate-source request for quote whenever the document library shows one drawing revision and the ERP (enterprise resource planning system) shows another. The halt is a hard stop, placed at step 4 of the chain where the package is built. It belongs to `supplier-escape-to-alternate-source`, a skill in Anthropic's Claude for Manufacturing plugin.